Contents of `slab/` and `media/` mostly clear themselves in an Amazon S3 bucket used for Enterprise Frontier Safeguards (EFS, in beta) customer-owned storage. When preparing on Claude Platform to delete the bucket's storage destination, find when the retention period ends for the last data sent to the bucket, then allow a few days beyond that. Most objects will have left by then. Delete nothing sooner: you would lose data, and Anthropic doesn't warn you.